**An interrupted workspace download: what starts it again**

Suppose the VM workspace bundle, which Claude Desktop on third-party (3P) fetches from `downloads.claude.ai`, stopped downloading because of a passing interruption. The user can get a fresh attempt in three ways: start a task, open a task, or click **Retry** where the app says **Couldn't download Claude's workspace**. Restarting the app works as well while the Claude tab is on. If a restart brings no new attempt, check the configuration: `disableAutoUpdates` set to `true` stops the app from trying the workspace download after a restart.